**`/pdf-viewer:sign`**

`/pdf-viewer:sign` is a slash command in Anthropic's PDF Viewer plugin (anthropics/knowledge-work-plugins repository) that places a signature or initials image on a page of a PDF.

```
/pdf-viewer:sign
```

The result is a visual signature only. It is not a certified or cryptographic digital signature. The plugin's README states the limit directly: "For legally binding e-signatures, use a dedicated signing service."